`session.status_idle` with `stop_reason.type: requires_action` is the event a Claude Managed Agents session emits when a tool under the `always_ask` permission policy is called. The session remains paused until the client sends a `user.tool_confirmation` event. Calls that the server pauses under the `auto` policy are answered with that same event. One exception applies to async tools: only the call asking for confirmation waits, and `session.status_idle` might not be emitted.

```json
{ "type": "user.tool_confirmation", "tool_use_id": "sevt_abc123", "result": "allow" }
```